**Adding a teaching or review mode to Claude Code**

A teaching mode, a review mode, or a setup for work other than coding all come down to a set of instructions that changes how Claude works. Claude Code takes those instructions from a Markdown file, one file per style. Plan on a restart after you create or change such a file, because the terminal reads styles at startup. The feature is named output styles, and your personal ones go in `~/.claude/output-styles/`.